A logistics company on an Enterprise plan has decided to pause Claude's access to employees' Chrome tabs while it reviews its browser rollout. Tomasz, the admin, has a colleague's screenshot of the settings screen, but his own menu looks different and he can't find the switch.

Both views are correct, because the control for Claude in Chrome, the extension through which Claude works in the page a user has open in Chrome, can sit in either of two places. On Team and Enterprise plans, the direct route is claude.ai/admin-settings/browser-extension. Depending on the organization's layout, that address opens **Organization settings > Claude in Chrome**, or it opens **Browser access** inside **Organization settings > Capabilities**. Whichever page appears, Tomasz turns Claude in Chrome off there, and he can turn it back on in the same place later.